**Do I have to write a throwaway SDK script every time I want to check on my Claude Managed Agents sessions?**

A shell is enough. Listing, fetching and watching sessions are ops and inspection calls, typically made from a terminal with the `ant` CLI instead of from application code:

```sh
ant beta:sessions list --transform '{id,title,status,created_at}' --format jsonl
ant beta:sessions retrieve --session-id "$SID"
ant beta:sessions:events stream --session-id "$SID" --format yaml
```

The first command lists sessions with their `id`, `title`, `status` and `created_at`; the list is paginated. The second fetches one session by its ID, held here in `$SID`. The third streams that session's events so you can watch them live.